Priya runs IT for a freight broker. Staff use Claude happily in Excel and Word through the company's LLM gateway, a service that routes requests to a model provider, but in their mailboxes messages fail and the model picker is missing.

Claude for Outlook supports fewer models than the other Office add-ins: Claude Opus 4.7 or later, or Claude Sonnet 5 or later. Her gateway uses the default `gateway_api_format: anthropic`, so the repair has four steps:

1. Serve a supported model under an ID that Outlook accepts, such as Claude Opus 4.7 as `claude-opus-4-7`, or another supported model under its Anthropic model ID, such as `claude-opus-5`.
2. List that ID in the `GET /v1/models` response for users' tokens.
3. Allow those tokens to call the model.
4. Ask each user to close the Claude pane, select an email, and select the Claude button again.